**New to the Claude API here. When deleting an external key config fails, where in the response do I find out which error it was?**

Look at `error.details.error_code` in the response body. For the Delete External Key endpoint (`DELETE /v1/organizations/external_keys/{external_key_id}`, part of the beta organization API), that field holds the endpoint's own error codes, of which there are two: `external_key_in_workspace_policy`, returned with HTTP status 400, and `sandbox_egress_restricted`, returned with HTTP status 403.

Those two aren't the only ways the call can fail. Like any Claude API method, it can also return the general HTTP errors, so your error handling needs a branch for failures that carry neither code.